**Tagging news articles by topic without seeding the answer**

A pipeline that files each article under sports, business or science needs Claude to choose among those three tags. Seeding the final assistant turn with the start of an answer, known as prefill, fails with a 400 error on Claude 4.6 and later models and on Claude Mythos Preview. The developer can instead constrain the response to a schema with structured outputs, or define a tool and list the three tags in its enum field.